Capping a C# tool-use conversation at ten iterations, while still seeing every response from the Claude API, takes one factory call and one asynchronous loop. The model, token limit and opening user message go into `MessageCreateParams`. The tools are passed separately as the second argument, and the cap is the named argument `maxIterations: 10`. The method that accepts all three is the beta `client.Beta.Messages.ToolRunner`, shown here with Claude Opus 5.6 and an existing `getWeatherTool`.

```csharp
var runner = client.Beta.Messages.ToolRunner(
    new MessageCreateParams
    {
        Model = Model.ClaudeOpus5_6,
        MaxTokens = 1024,
        Messages = [new BetaUserMessageParam { Content = "Is it raining in Seattle?" }],
    },
    [getWeatherTool],
    maxIterations: 10
);

await foreach (var message in runner)
{
    // Loop body runs once per response.
}
```